Getting Claude usage and cost reports to line up with codes an organization already uses internally requires those codes to be attached to claude.ai projects as tags. Claude Enterprise organizations can apply them from their own systems; Anthropic's illustration shows a response tagging a project with `cost_code` `CC-4410`. This capability comes from the Admin API for project tags, which Anthropic released in beta on Dec 10, 2026 for eligible Claude Enterprise organizations.